Two pieces of Claude Code configuration can explain why critical-path removals still get their usual prompt or denial in `bypassPermissions` mode. A `PreToolUse` hook may be returning `ask` for the removal, which you fix by changing its return value. Or some settings file may set `permissions.blockReadsOutsideWorkingDirectories` to `true`, which you fix by taking it out of each such file and restarting `claude`. Either one overrides `CLAUDE_CODE_EVEN_MORE_DANGEROUSLY_SKIP_PERMISSIONS`, the v2.1.311-or-later variable that lets destructive deletes run unasked and is meant only for isolated environments you can afford to lose.